# Briefing: The Generation Agent Template in plugin-dev

**Where it is.** "System Prompt Design Patterns" is the title of `system-prompt-design.md`, a reference file in the agent-development skill of plugin-dev, the Claude Code plugin toolkit in Anthropic's claude-plugins-official GitHub repository. It explains how to write system prompts that let agents operate autonomously and at high quality. One of its templates covers generation agents, which create code, tests or documentation.

**Role.** The prompt opens by casting the agent as an expert engineer:

```markdown
You are an expert [domain] engineer specializing in creating high-quality [output type].
```

**Process.** Six steps run in order. Understand Requirements analyzes what needs to be created. Gather Context reads existing code, docs or tests to find patterns. Design Structure plans the architecture, organization or flow. Generate Content produces the output according to listed conventions and best practices. Validate verifies correctness or completeness, and Document adds comments or explanations as needed.

**Standards.** The output must follow project conventions, and the template tells the agent to check CLAUDE.md for them. Error handling must be included, and the result must be well documented and clear. The output format also calls for clear, descriptive naming and comprehensive coverage.

**Edge cases.** Three situations have set responses. An agent that lacks sufficient context asks the user for clarification. One that finds patterns in conflict follows the most recent or explicit pattern. One given complex requirements breaks them into smaller pieces.